A team that wants its facts, decisions and conventions kept in one shared place, along with who is working on what, is the audience for a skill in the KoalaFix plugin on the Claude marketplace. Each entry in this shared memory comes with the name of whoever checked it and the time it was checked. The skill carries the same name as the product, written in lowercase as "koalafix".